"Code for loved ones," a Builder stage session at Code w/ Claude 2026 Tokyo, told how a solo builder used Claude to create an app. The app had two purposes: to let the builder and his girlfriend bypass language barriers, and to help them learn each other's languages. Siyuan Yan (Matt) of Kyushu University was the listed presenter.